**My chat UI shows a "waiting" badge on things the user sends to a Claude Managed Agents session. What field tells me an event hasn't been handled yet?**

Use `processed_at`. On a persisted event it is an ISO 8601 timestamp that is set when the event finishes processing. For an event you sent, `null` means it is still queued behind earlier events, which is the state your badge describes.

Three event types won't show that state: `user.define_outcome`, `user.custom_tool_result` and `user.tool_result`. These are processed on receipt, so they are echoed back with `processed_at` already populated. A `user.message`, by contrast, can sit at `null` while earlier events are ahead of it.